The only commercial lawyer at a growing analytics company negotiates customer deals in the morning and vendor purchases in the afternoon. During setup of the Commercial Counsel plugin from Anthropic's claude-for-legal repository, he asked for both kinds of playbook and then found that only the selling positions had been built.

That is the expected order. When a user picks both sides, setup builds the sales-side playbook (where the company is the vendor) first. The purchasing-side playbook (where the company is the customer) is built afterward with a second run of the cold-start interview:

```
/commercial-legal:cold-start-interview --side purchasing
```

The configuration holds both playbooks in parallel, so the second run leaves him with two sets of positions. The review skills check which side applies before reading the playbook, which matters because the side flips nearly every position, such as liability caps and indemnity direction.